**URL and clicks for creating an Enterprise Admin API key? Short version, please.**

For a Claude Enterprise organization, sign in to claude.ai and go to https://claude.ai/admin-settings/api-access. In the menu, that page is **API** under **Organization settings**. Then:

1. Find the **Keys** section.
2. Click **Create key**.
3. Type a name and select the scopes.
4. Click **Create**.
5. If `delete:compliance_user_data` is one of the scopes, click **Confirm and create key** as well.

You need the primary owner or organization owner role. Settle the scope list first, because scopes can't be added afterward, and copy the secret right away, because it's displayed in full only once.